**MCP event subscriptions in Claude Code: duration**

Subscriptions to events from MCP (Model Context Protocol) servers were added to Claude Code in 2.1.349 (December 16, 2026) as an opt-in beta on Pro, Max and Ultra. Claude Code 2.1.352 (December 17, 2026) then changed them so that they no longer ended after 30 minutes in Remote Control, VS Code and Claude Desktop sessions.